Burndown rates define how usage counts against Priority Tier capacity, the tokens-per-minute commitment in the Claude API's legacy service tiers. On the input side, each token read from the cache counts as 0.1 tokens. Each token written to the cache counts as 1.25 tokens with a 5-minute TTL (time to live) and 2.00 tokens with a 1-hour TTL. Other input and output tokens count as 1 token each, except that US-only inference on Claude 4.6 and later models counts as 1.1. The rates reflect the relative pricing of each token type.